Health Data Avatar (HDA) processes medical files in four ways, by the account of its Claude marketplace listing. The plugin parses files written in multiple languages and summarises them in the language the user prefers. It also builds timelines. Finally, it turns fragmented records into "AI-readable context," the listing's phrase for health information put in a form that an AI can read.